**Q: Does the Claude Code plugin in Claude for commerce quit once the boilerplate is generated, leaving testing and extensions to me?**

No, scaffolding is one command out of four. Together they take you from nothing to a tested shopping or merchant agent:

```
/scaffold-commerce-agent
/add-commerce-flow
/author-commerce-evals
/review-commerce-agent
```

The first interviews you about your stack and scaffolds the agent. The second extends an existing agent by one flow. The third produces an eval suite, including a replay gate for CI. The fourth examines an agent that you already run, compares it with the reference implementation, and converts whichever parts you select. The plugin ships with Claude for commerce, an open-source blueprint, and uses the cloned repository as its reference.